Click through a web page or write a script? The platform engineer at a crop-advisory service for farm cooperatives prefers code, but doesn't want to learn halfway through that code can't finish the job.

A company that offers Enterprise Frontier Safeguards (EFS) on Claude Platform can create its EFS workspace either in the Claude Console or with the Admin API. Two cases call for the Console. In the first, the company needs approval of a user profile for its whole application, and the Console can request that approval. In the second, the Admin API request returns `baa_confirmation_required`, and the workspace has to be created in the Console instead.

The engineer therefore settles the profile question first. If no whole-application approval is needed, the script is the way to start, with **Create workspace** on the Workspaces page as the fallback for that error.